**Refreshing a page that an earlier session published**

When one Claude Code session published a live page on claude.ai and you want a different session to revise it, tell Claude which page you mean. Pasting the page's address into the prompt does this; the address has the form `https://claude.ai/code/artifact/...`. The alternative is to attach the page to the current session by running `/artifacts`. These published pages are called artifacts, a feature of the Pro, Max, Ultra, Team, and Enterprise plans.